A pool maintenance company's Claude chatbot calculates quotes through tool use. Its Python Streamlit page prints the entire history, so customers see the internal briefing at the top and raw data structures wherever a quote was computed.

The app in Anthropic's customer support agent guide filters the display twice:

```python
for message in st.session_state.messages[2:]:
    # ignore tool use blocks
    if isinstance(message["content"], str):
        with st.chat_message(message["role"]):
            st.markdown(message["content"])
```

The slice `[2:]` skips the first two messages, which are the task instructions and the `"Understood"` acknowledgment. The `isinstance` test ignores tool use blocks, since tool calls and tool results are stored as lists of content blocks rather than as strings. Each remaining message is rendered with `st.markdown` inside `st.chat_message` for its role. Both filters affect only what is shown; the stored history stays complete.